Jonas, a junior data engineer, loaded a large set of news articles into MongoDB and ran his first chatbot question. Only five articles were listed beneath the answer, and he suspects the import failed.

Five is the expected count in the Claude Cookbook's Python tutorial on building a RAG system (answers generated from retrieved context) with Claude and MongoDB, published March 6, 2024. Its example query, "Give me the best tech stock to invest in and tell me why", shows five retrieved articles in the printed source information. The number comes from the `$vectorSearch` stage of the MongoDB aggregation pipeline, which performs the embedding similarity search:

```python
"$vectorSearch": {
    "index": "vector_index",
    "queryVector": query_embedding,
    "path": "embedding",
    "numCandidates": 150,
    "limit": 5,
}
```

`numCandidates` is the number of candidate documents considered, and `limit` is the number of results returned. Jonas's five entries match `"limit": 5`.